**`memory.py` in the Agent SDK workshop**

`memory.py` holds the memory implementation of the workshop's guided demo, written with the Claude Agent SDK for Python, and it has two halves. The tool half uses the `@tool` decorator and an MCP (Model Context Protocol) server, the same pattern as the demo's research tools. The hook half has a different shape: an async function with a specific signature, wrapped in `HookMatcher`. That hook reads `memory_store.json` and returns a dictionary of this form:

```python
return {
    "hookSpecificOutput": {
        "hookEventName": "UserPromptSubmit",
        "additionalContext": "MEMORIES FROM PREVIOUS SESSIONS:\n- [preferences] User prefers bullet points...",
    }
}
```